**Reporting a Claude Tag federated access failure. Is "it broke this morning" OK?**

No. Give your Anthropic account team the time of the failing request, and state the time zone with it. For Claude Tag's federated agent access, the time matters because Anthropic's logs record why a token was refused or not issued, and the time together with the connection name is enough to find that entry.

So pick a specific request that failed through your gateway, AWS role, Google Cloud identity, or authorization server connection, and write down when it happened and in which zone. Add your organization name, the channel, and the error text Claude reported. A token should never be part of the report.